Where do timing records for an agent's shell commands come from when those commands run on your own hardware? A developer at a 3D-print shop asks this after searching for them on the API side. His agent prepares model files on the shop's workstation.

He is using a Claude Managed Agents self-hosted environment (beta), which keeps the agent loop on Anthropic's orchestration layer and moves tool execution into his container. For tools that the sandbox runs, the API emits no tool spans.

The spans come from the SDK environment worker, `EnvironmentWorker`, which polls for work and executes the tools. The Python, TypeScript and Go versions emit OpenTelemetry tool spans in their own process, grouped under one `anthropic.environment.work` span per work item. To receive them, he registers a tracer provider in that worker process and makes sure the sandbox can reach his tracing backend.